Daily inventory reports are delivered into the same Amazon S3 bucket that holds your data in Enterprise Frontier Safeguards (beta) customer-owned storage, and that delivery needs a permission on the bucket's KMS key. Amazon S3 must be able to call `kms:GenerateDataKey`, scoped to your account and that bucket. Administration of the key stays with your AWS account. Both grants are written in the CloudFormation template's key policy, which a self-built key should copy.